# Troubleshooting: the Claude Opus 5.6 change list doesn't match what your application shows

**Symptom.** You read "What's new in Claude Opus 5.6" and then tested your Claude API application on the model. Either your prompts behave in ways the page didn't lead you to expect, or you still don't know which lines of code to edit.

**Cause 1: your starting point is older than the page's baseline.** "What's new in Claude Opus 5.6" measures the model against Claude Opus 5.5, and what it reports are the changes from that version. If your prompts were written for an earlier model, the page's comparison starts from a model that you never tuned for.

*Fix:* Read "Prompting Claude Opus 5.5" first, then apply the prompting patterns for Claude Opus 5.6. If your prompts already run on Claude Opus 5.5, keep them, and edit them only where you observe a behavior that the Claude Opus 5.6 prompting guide describes.

**Cause 2: you need code edits rather than a description of changes.** Instructions on what to change in your code have their own page.

*Fix:* Open the Claude Opus 5.6 migration guide at platform.claude.com/docs/en/models/opus-5-6/migration-guide.

**Getting help with the prompts.** Claude Code can update your application's prompts with this command:

```text
/claude-api update my prompts for claude-opus-5-6 using https://platform.claude.com/docs/en/build-with-claude/prompt-engineering/prompting-claude-opus-5-6. Only fix behavior that I confirm.
```

The Claude Opus 5.6 prompting patterns are meant for applications that call the API directly. Claude Code builds its own requests and prompts, so you don't need to add those prompts to Claude Code itself.